**How to register MCP resources, from one URI to many**

In the Model Context Protocol (MCP), a resource is URI-identified data that the host application reads. These steps use the examples from the `resources-and-prompts.md` reference of the `build-mcp-server` skill (`mcp-server-dev` plugin, anthropics/claude-plugins-official).

**Step 1: register a static resource.** In the TypeScript SDK, `server.registerResource` takes a name, a URI, a metadata object and an async handler. The metadata carries `name`, `description` and `mimeType`. The handler is given `uri` and returns a `contents` array.

```typescript
server.registerResource(
  "config",
  "config://app/settings",
  { name: "App Settings", description: "Current configuration", mimeType: "application/json" },
  async (uri) => ({
    contents: [{ uri: uri.href, mimeType: "application/json", text: JSON.stringify(config) }],
  }),
);
```

With fastmcp in Python, a decorated function that returns a string does the same job.

```python
@mcp.resource("config://app/settings")
def get_settings() -> str:
    """Current application configuration."""
    return json.dumps(config)
```

**Step 2: switch to a template when one address is not enough.** Dynamic resources rely on RFC 6570 URI templates, so a single registration covers many URIs. Both `file:///{path}` and `db://{table}` are templates of this kind.

**Step 3: pass the template in place of the fixed URI.** Import `ResourceTemplate` and hand an instance of it to the same method. The template variables reach the handler as its second argument.

```typescript
import { ResourceTemplate } from "@modelcontextprotocol/sdk/server/mcp.js";

server.registerResource(
  "file",
  new ResourceTemplate("file:///{path}", { list: undefined }),
  { name: "File", description: "Read a file from the workspace" },
  async (uri, { path }) => ({
    contents: [{ uri: uri.href, text: await fs.readFile(path, "utf8") }],
  }),
);
```

In fastmcp the template is written in the decorator, and its variable appears as a parameter of the function.

```python
@mcp.resource("file:///{path}")
def read_file(path: str) -> str:
    return Path(path).read_text()
```